**"Unknown is an answer" (Claude Code Migration Kit)**

"Unknown is an answer" is the eighth standing rule in the CLAUDE.md of Anthropic's Claude Code Migration Kit. It applies when neither the rulebook (the migration's rules) nor the inventory (the gap inventory from Step 1) decides a question. Claude then translates to the most conservative representation the target language offers, leaves a greppable TODO marker, and keeps moving. The file's justification reads: "A searchable artifact beats a stalled batch."